**I'd like my own specialized helper in Claude Code, but I figured I'd have to write the whole thing by hand. Is that right?**

You don't have to author it yourself. In Claude Code, you can create a custom subagent by asking Claude to write it. A subagent is an isolated assistant that takes delegated tasks, works in its own context window, and returns a focused summary. For example, you could ask Claude to write a subagent for code review or one for documentation generation. To make the result reliable, design it with a structured output format, obstacle reporting, and limited tool access.